**Glossary: terms for reading Claude Enterprise custom roles**

These terms appear in Admin API responses for Claude Enterprise (claude.ai) organizations.

**Custom role.** A role defined in claude.ai organization settings or provisioned by Anthropic. The API reads custom roles and never changes them. Reads accept the `read:members` scope and an organization-level key, and the catalog that comes back belongs to that organization.

**`id`.** The role's identifier, such as `rbac_role_01CdEfGhIjKlMnOpQrStUv`. It is the value to store for a lasting reference.

**`display_name`.** The field holding a role's name. On a role that Anthropic provisioned, it can differ from the label in claude.ai, and Anthropic might change it.

**`rbac_role_permission`.** The type of each row in a role's permission list. A row pairs one `resource` with one `action`.

**`resource`.** What the permission applies to: the organization's product features, a connector tool, a connector OAuth scope, one connector, or every connector. The `organization` type carries `organization_id`. The `connector_tool` type carries `connector_id` and `tool_name`.

**`action`.** What the row grants on its resource. For example, `use` can be granted on the tool `search_tickets`.

**Blanket grant.** An `organization` permission with one of the two actions below, listed as a single row and not expanded.

**`capability_access_all`.** The blanket grant for every product feature.

**`capability_access_all_ga`.** The blanket grant for every stable product feature, meaning each one not labeled beta or research preview.

**Blanket exclusions.** Three things fall outside both blanket grants: model access, the admin-panel permissions prefixed with `permission_`, and `inference_hooks_inspection`. A role holds `inference_hooks_inspection` only when a row names it.